**Personalization as feedback to a new Claude model**

Claude's personalization strategies, namely memory, past-chat search and projects, can be thought of as giving feedback to a new model. If a new Claude model turns out more or less talkative than a user would prefer, or has a different tone, the user can use these strategies to shape its behavior. That shaping can happen at three scopes: within a conversation, within a project, or across the user's entire account.